`/v1/organizations/users` is where the Claude Admin API keeps an Anthropic organization's members. The resource is called `users` in every interface. Three operations are exposed on the SDK accessor `client.beta.organization.users`: `list`, `update` and `remove`. The `ant` CLI mirrors them as `ant beta:organization:users list`, `update` and `remove`. In Python, `limit` sets the page size, not the total, and the iterator fetches further pages on its own:

```python
for member in client.beta.organization.users.list(limit=10):
    print(member)
```